**Installing a plugin that needs an incompatible dependency version**

No version can satisfy both `~2.1` and `~3.0`. If a user has a Claude Code plugin that constrains a dependency (another plugin it relies on) to `~2.1` and then tries to add a second plugin that constrains it to `~3.0`, the existing setup is preserved: the first plugin and the shared dependency do not change. The second plugin's installation is what fails, and Claude Code reports it with a message that reads `has conflicting version requirements`.